After a bad deploy, Nadia's service throws a burst of new errors. Some never get a pull request, and one run stops partway through.

Two limits in the Sentry autofix quickstart (anthropics/claude-quickstarts) explain this. When `AUTOFIX_MAX_ACTIVE` sessions are in flight, the host logs "fixes are already running" and skips the new issue. Sentry does not redeliver it, so Nadia must run it herself once there is room, or raise the limit:

```bash
npm run fix -- <SHORT-ID>
```

The interrupted run hit the spending cap, `AUTOFIX_MAX_USD`. Such a run ends `failed` with the note `stopped: budget_reached`. Raising the variable applies to new sessions. To resume the paused session, Nadia raises that session's budget in the Console.